Input, output, cache read and cache write are the four categories into which Claude Code's Stats panel breaks down tokens, and its totals include cache tokens. Separately, the permission checks of auto mode have lower prompt-cache costs because one cached conversation prefix is reused from decision to decision. Both improvements shipped in Claude Code 2.1.221.